The read and update scopes for Zoom Phone outbound calling each cover two endpoints, according to the Zoom plugin's granular OAuth scopes reference in anthropics/knowledge-work-plugins. At every level (account, site, user, common area), the read scope serves both getting the outbound calling countries and regions and listing the exception rules. The update scope serves both updating the countries or regions and updating an exception rule. The write scope adds an exception rule, and the delete scope deletes one. As an example, `phone:update:user_outbound_calling_rule:admin` is listed for both user-level update endpoints.